To see what Terraform sends to Claude Platform, a developer on a language-tutoring kiosk project has started setting up a local proxy to capture traffic. A resource isn't coming out as expected, and the terminal output says too little.

The Anthropic Terraform provider (`anthropics/anthropic`) can log every request and response itself. Set the environment variable `TF_LOG_PROVIDER` to `DEBUG`, and redirect standard error to a file:

```bash
TF_LOG_PROVIDER=DEBUG terraform apply 2> provider.log
```

The developer can then read the exchanges in `provider.log`. In the logged API requests and responses, the provider redacts its own credentials and every field that the schema marks as sensitive. A secret can still show up elsewhere, such as in another field or an error message, so check the file before sharing it.